**Workforce Identity or Google sign-in on Vertex AI in Claude Desktop**

A cloud engineer at a manufacturer set up Claude Desktop on Vertex AI with an interactive login plus an audience value, and the app worked out that federated workforce sign-in was meant. Since October 2026, inference no longer starts.

Claude Desktop v1.40609.0 (2026-08-27) deprecated combining `inferenceCredentialKind: "interactive"` with `inferenceVertexWorkforceAudience`, accepting the pair until October 7, 2026, 12:00 PM Pacific Time. After the cut-off, the audience no longer implies Workforce Identity. The `interactive` kind then needs `inferenceVertexOAuthClientId`, or inference does not start.

The fix depends on intent. For Workforce Identity, which is this engineer's case, the kind changes:

```json
"inferenceCredentialKind": "workforce"
```

An organization that means Google sign-in instead removes the audience, keeps `"interactive"`, and supplies `inferenceVertexOAuthClientId`.